**Measurement discipline and quality standards compared**

Anthropic's Enterprise AI Transformation Guide addresses errors and accuracy in two places within "Step 1: Lay the foundation." One is measurement discipline, the practice of recording and reviewing how an AI pilot performs. The other is quality standards, a component of the AI governance framework. They do different work.

| | Measurement discipline | Quality standards |
|---|---|---|
| Nature | Data collection and review | Governance policy |
| Concern | The pilot's impact and adoption | How AI outputs are reviewed |
| Contents | Usage analytics, automated collection, scheduled reviews | Review requirements, accuracy thresholds |

**Measurement records what happened.** The guide recommends usage analytics covering every AI interaction, including how much time was spent, which features were accessed, which tasks were completed, and what error rates users encountered. Gathering the data should be automated wherever that is possible, both for accuracy and to lighten manual reporting. The guide remarks that AI is well suited to this job, calling it "a great use case for AI."

**Reviews read the direction.** In the review cadence that the guide suggests, monthly business reviews analyze trends to show whether the pilot is on course for its success thresholds. Two early warning indicators it mentions are a drop in user engagement after the initial month and a plateau in efficiency gains.

**Quality standards set rules for outputs.** By specifying review requirements and accuracy thresholds, they draw the line between AI outputs that need human verification and those that can proceed autonomously.